`client.beta.agents.create` in the Anthropic Python SDK (`anthropic>=0.121.0`) creates a Claude Managed Agents agent, and its `multiagent` argument can attach an advisor, a more capable model that the agent consults mid-turn. The `model` argument sets the working model, while the roster entry of type `advisor` sets the consulted one. This beta call gives a `claude-sonnet-5-5` agent a `claude-opus-5-5` advisor:

```python
import anthropic

client = anthropic.Anthropic()
SYSTEM = "You are a backend engineer designing HTTP APIs."

designer = client.beta.agents.create(
    name="api_designer",
    model={"id": "claude-sonnet-5-5"},
    system=SYSTEM,
    tools=[{"type": "agent_toolset_20260401"}],
    multiagent={
        "type": "coordinator",
        "agents": [{"type": "advisor", "model": "claude-opus-5-5"}],
    },
    betas=["managed-agents-2026-04-01"],
)
```